**Q: What happens to the leftover session volumes at the next upgrade? Docker Compose, self-hosted Claude Managed Agents, currently rolled back to 0.16.x.**

The outcome depends on what became of each session.

- **Sessions that were archived, deleted, or lost in a database restore:** the upgrade deletes their volumes. This happens even when idle cleanup, the feature that removes files of long-idle sessions, is turned off. Copy these volumes before you start the upgrade.
- **All other sessions:** the upgrade returns their files to `/workspace` as they were before the rollback.

The volumes are sitting unused right now because 0.16.x and earlier don't mount them. They remain on disk, which is what makes copying possible, so sort your sessions into those two groups and copy the first group ahead of the upgrade.